Three exceptions might all want cell B: each move works individually, but together they conflict. Untangling that is treated as a scheduling decision, beyond what Claude can check, so the instruction is to "say that they interact and stop." The moves are handed over one by one with the conflict identified and are never merged into a plan. This follows from a broader rule that proposals address single significant exceptions instead of the whole day, set by the daily-production-report skill of Anthropic's Claude for Manufacturing plugin.